**How MCP clients and servers signal authorization extension support**

To learn whether a Model Context Protocol (MCP) server supports an authorization extension, a client looks at the capabilities that `server/discover` returns. In the other direction, every request's `_meta` carries the client's `io.modelcontextprotocol/clientCapabilities`, whose `extensions` field declares what the client supports. OAuth Client Credentials and Enterprise-Managed Authorization both rely on this exchange, which is MCP's standard extension negotiation mechanism.